**What a missing user profile means in the enforcement lists**

If you list your user profiles by enforcement status and one of them doesn't appear, that profile has no open enforcement action. This listing is the user profile step of catching up on missed events in organization webhooks, a beta feature of the Claude API, and Anthropic doesn't send the two user profile events themselves. The step comes second: each catch-up begins by verifying that the endpoint's `state` is `enabled`, and then covers the resources for each event group in use.